A product manager's team changes often. He wants an automation that gives newcomers access to a Zoom Whiteboard project, shows who currently has access, adjusts those people and removes anyone who leaves the team.

These people are the project's collaborators, and the Zoom plugin's granular OAuth scopes reference, in the partner-built section of Anthropic's knowledge-work-plugins repository, lists four scopes (permission strings for Zoom API endpoints) for them. Sharing a project to new users uses `whiteboard:write:project_collaborator`. Getting the collaborators of a project uses `whiteboard:read:project_collaborator`. Updating project collaborators uses `whiteboard:update:project_collaborator`, and removing a collaborator from a project uses `whiteboard:delete:project_collaborator`. All four also exist with an `:admin` suffix, for example `whiteboard:delete:project_collaborator:admin`. The resource name stays the same while the action word changes, so his automation's four tasks map to four distinct scopes.